# How to turn on the Microsoft 365 connector in Claude Desktop on 3P

Claude Desktop on 3P (third-party) bundles some connectors that an administrator enables through `managedMcpServers`, the managed-configuration key for organization-pushed MCP servers. A bundled connector is chosen with the `server` attribute, which takes the place of a transport. Each built-in server has its own fields: `microsoft365` appears as **Microsoft 365** in the in-app configuration window, and `websearch` appears as **Web search**.

**Step 1. Collect two IDs.** The Microsoft 365 entry requires `tenantId`, your organization's Microsoft Entra directory (tenant) ID, and `clientId`, the client ID of the OAuth app. The client ID is optional only for GitHub, where people can use their GitHub CLI sign-in instead.

**Step 2. Pick the Microsoft cloud.** `azureCloud` decides which cloud handles sign-in and Graph. Commercial Microsoft 365 uses `global`. The values `us-gov-high` and `us-gov-dod` select US Government clouds, which need your own app registration.

**Step 3. Decide on scopes.** The `scope` string sets what the server may ask for at sign-in. Leaving it blank makes the server request Desktop's default set of read scopes.

**Step 4. Add the entry.** Give it a unique `name` and set `server` without a transport:

```json
[
  {
    "name": "m365",
    "server": "microsoft365",
    "tenantId": "<your-entra-tenant-id>",
    "clientId": "<your-oauth-app-client-id>",
    "azureCloud": "global"
  }
]
```

This array is a value for `managedMcpServers`. It enables the connector for a commercial tenant and, because it sets no `scope`, requests the default read scopes.